**Jumping to the Installed, Errors or Stats tab of Claude Code's plugin panel**

Two tabs of the Claude Code plugin panel depend on the session. The **Errors** tab is reachable directly where `/notifications` is available, and the **Stats** tab where `/skill-doctor` is available. Asking for either one elsewhere lands you on **Discover**. To request them in an interactive terminal session, type `/plugin errors` or `/plugin stats`. For the **Installed** tab, the command is `/plugin manage`.

```text
/plugin manage
```